**Part of our fleet runs on a model older than Claude 4.5, and those calls never report `model_context_window_exceeded`. Why?**

On models earlier than Claude 4.5, that stop reason has to be enabled. Add the `model-context-window-exceeded-2025-08-26` beta header to those Claude Messages API requests. For Claude 4.5 and later models, the API can return the value without that header. In both cases, `stop_reason: "model_context_window_exceeded"` means the same thing: Claude stopped because it reached the model's context window limit. The response remains valid but should be treated as truncated, and the stop reason lets you request the maximum possible tokens without knowing the exact size of the input.